Chatbots, Team Chat, meetings, users, phone and the Video SDK each have a matching client in a Zoom Rivet app. For chatbots it is `ChatbotClient`, for Team Chat `TeamChatClient`, and for the Video SDK `VideoSdkClient`. Meetings, users and phone appear with a wildcard as `Meetings*Client`, `Users*Client` and `Phone*Client`. This list of Rivet module clients is given by the rivet-sdk skill in the Zoom plugin, a partner-built plugin in the anthropics/knowledge-work-plugins repository.